**What comes with the Treblle plugin for Claude, and does any of it run locally?**

Part of it does. Under "What's included", the Treblle plugin's listing in the Claude plugin marketplace shows a component named Treblle, the same name as the plugin itself, and marks it "Runs on your computer". The listing also shows a component named api-discovery, whose job is to check Treblle for APIs and endpoints that already exist before new ones get built and to discover what APIs an organization already has. The note about running on your computer is attached to the Treblle component. As a whole, the plugin offers read-only access to your Treblle data.